Volunteers on condo boards want their meeting packets summarized, and the developer building the service must set a subscription price. She has left a blank cell in her spreadsheet labeled "charge per uploaded file" and cannot find a number for it.

That cell stays empty. PDF support on the Claude API adds no PDF fee of its own; the tokens are billed at standard API pricing. What varies is the token count, which depends on two things: how much text is extracted from the document in total, and how many pages it has. Pages matter because each one is also converted into an image that uses visual tokens.

A long, dense packet therefore costs more than a two-page agenda. To put figures in the spreadsheet, she can run typical packets through token counting, which estimates the cost of specific PDFs.